**I'm moving our federation rule from the Default Workspace to a new one. Anything extra to do?**

*The old setup never had a step for adding the service account anywhere, so I assumed membership doesn't matter. Python SDK, Claude Platform.*

Membership does matter. In workload identity federation, token exchange needs the service account to be in the workspace that the federation rule names. Your old setup worked because a service account is already in the Default Workspace, which is the one case where you skip this step. For the new workspace, add it through the Admin API, where `sa` is your service account:

```python
client.beta.organization.service_accounts.workspaces.add(
    sa.id, workspace_id="wrkspc_...", workspace_role="workspace_developer"
)
```

Use the same `workspace_id` as the rule. Service account endpoints require an `org:admin` OAuth token and reject API keys.